**A teammate's tool call that nobody approved**

In a Claude Code agent team, a teammate's tool call can end up without approval from anyone because the request for permission was lost on its way to the lead. The request travels as a write to the lead's mailbox file, and when that write fails the lead has nothing to act on. The message that identifies this case is `The permission request could not be delivered to the team lead (mailbox write failed)`.